Priya builds a research assistant on Claude Managed Agents on Amazon Bedrock (beta API). A long job stopped partway, and her dashboard recorded it as a failed request. She lists the session's errors:

```
GET /anthropic/v1/sessions/{session_id}/events?types[]=session.error
```

The `session.error` event carries a `BetaManagedAgentsToolUseLimitReachedErrorObject`. No request failed. The turn reached one of two caps on tool use, and the error's `message` names the one that applied.

The first cap counts tool-use rounds, where a round is one model response that calls tools together with the running of those tools. The second counts consecutive model responses that each ask for a single tool call but hit the model's output or context limit before the call is complete. None of those cut-off calls runs. Priya displays `message` and relabels the case as a limit.